**Q: I thought the Anthropic SDK always needs an API key. After `ant auth login`, do I still have to pass one to the client?**

You don't. After you sign in with `ant auth login`, the Anthropic SDK and the `ant` CLI both pick up your signed-in credentials automatically. In Python, the client needs no arguments:

```python
from anthropic import Anthropic

client = Anthropic()
```

One condition applies: the automatic use of your sign-in holds only when the `ANTHROPIC_API_KEY` environment variable is not set. The SDK and the CLI read that variable on their own, so if your sign-in seems to be ignored, check whether an earlier `export` left `ANTHROPIC_API_KEY` set in your shell.